# Questions and answers: background code in Code Mode

These answers concern Code Mode, the experimental Claude Code feature in which Claude carries out a task by writing JavaScript that makes tool calls.

**What does background code offer?**
The conversation stays open while the code runs, and the code has up to two hours. It depends on the permission mode at launch: start the session in auto or `bypassPermissions` mode.

**I launched with `--tools` and a list of tool names. Why does Claude still wait?**
Passing tool names to that flag is a known reason. Begin a new auto mode session with Code Mode on and omit `--tools`.

**I chose my session from the `claude --resume` list, and Claude waits. What should I do?**
Check your version first. Before v2.1.328 you have two options. You can exit, update Claude Code, and repeat the same `claude --resume` command with Code Mode on. You can also keep your version and use `--continue` in place of `--resume`. When the update doesn't end the waiting, start a new session in auto mode.

**How do I stop code that is running?**
That depends on what Claude is doing. While it is responding or waiting for the code, press `Esc`. Once it has finished responding and the code continues in the background, run `/tasks`, select the running task, and press `x`.

**Does stopping the code stop everything it started?**
Not necessarily. Subagents, shell commands, and MCP calls launched by the code can still be running. Open `/tasks` after you stop the code, then select each leftover entry and press `x`.